Each row of a civil element chart shows what proves the element and what cuts the other way, the latter being cited as the row's vulnerability. Support carries a precise pin cite, for example `[Def.'s Resp. to RFA No. 5]` for an admission, `[Trial Ex. 14 at 2]` for an exhibit, `[Jones Expert Rep. at 18]` for an expert report or `[Pl.'s Resp. to Interrog. No. 8]` for a discovery response. Depositions, declarations, produced documents and, for purely legal elements, statutes or cases also qualify. Testimony and documents are quoted verbatim, never paraphrased. This is the mapping step of the `claim-chart` skill in Anthropic's claude-for-legal litigation-legal plugin.